Keeping a separate terminal for Claude organization administration isolates the environment variables that you change there, but it doesn't isolate the choice of profile. A second terminal, open for everyday work, can run `ant` CLI commands as an admin from the moment of the admin sign-in until you switch the profile back. Other clients that use the active profile are affected in the same way. The cause is `ant auth login --profile admin --admin`, which makes `admin` the active profile for all your shells.